**Bids the buyer has not decided on**

A price received from a supplier is different from a price that a buyer has chosen, and Anthropic's claude-for-manufacturing plugin keeps the two apart on a quote. Where no selection record documents a buyer's decision, the `quote-build` skill withholds the label sourced from the bid. It gives the bid's date and, following the supplier-bid contract, cites it as "a supplier quote, not awarded".